An auction house's price-research agent was first set up on Kubernetes at release 0.14.0. Its sandboxes reach the web through a gateway, and the engineer preparing the next upgrade wants to catch configuration errors before running anything.

One check matters for self-hosted Claude Managed Agents installs first made at 0.15.0 or earlier. Each sandbox values file that sets `egress.mode: gateway` has to name the server's two Services, and `helm upgrade` fails without them. The correct values depend on `earlierNames` in the server values file, the setting that keeps older `cma-onprem` object names. The auction house has `earlierNames: true`, so it adds this to each such file:

```yaml
egress:
  gateway:
    serverService: cma-onprem
    serverEgressService: cma-onprem-egress
```

A deployment with `earlierNames: false` fills the same two keys with `cma-server` and `cma-server-egress`.